# Self-test: Claude API limits, waits, and interrupted streams

**1. A 200 MB request goes to the Token Counting API on the first-party Claude API. What comes back, and from where?**
A 413 `request_too_large` error, returned by Cloudflare before the request reaches the API servers. Token Counting and Messages are each capped at 128 MB. The same size is within the Batch API's 256 MB and the Files API's 500 MB maximums.

**2. A retryable failure has no `retry-after` header. How does a Claude SDK time the next attempt?**
It applies exponential backoff from 0.5 to 8 seconds. Had the header been there, the SDK would have waited as long as it said.

**3. A shell script calls the API with no SDK. What retry duties does it take on?**
It should follow `x-should-retry` and `retry-after`, use backoff, and enforce a retry limit.

**4. True or false: in the Python SDK, `APIError` catches a stream whose connection stalls halfway.**
False. Drops and stalls in mid-stream raise `httpx2.TransportError`; `httpx2` is the HTTP library the SDK uses. `APIError` does catch error responses, stream error events, client timeouts, and connection failures before a response.

**5. Two TypeScript functions stream a reply, one with `client.messages.stream()` and one with `stream: true`. Both connections drop. What does each catch?**
The first catches `AnthropicError`. The second catches the runtime's own error, such as `TypeError`.

**6. Which failures slip past `AnthropicException` in the C# SDK?**
Two do: a client timeout (.NET's `TaskCanceledException` in `System.Threading.Tasks`) and a mid-stream drop (.NET's `IOException` in `System.IO`). It does cover `AnthropicApiException` (error responses), `AnthropicSseException` (stream error events), `AnthropicServiceException` (both), and `AnthropicIOException` (connection failure before a response).